After hearing that a new default API version can cause 400 errors for older Claude models on Amazon Bedrock, the maintainer of a farm-equipment parts lookup searches his project for an Anthropic package to pin. He finds none. His Python code calls Bedrock's `InvokeModel` API through Boto3, an AWS SDK, to reach Claude Opus 4.6.

His requests are outside the change. The default of API version `2026-10-21` comes from the latest Anthropic SDK, and it is what Claude models numbered 4.6 or lower don't support on Bedrock. With `InvokeModel` called through an AWS SDK such as Boto3, the developer writes `anthropic_version` into the request body himself, so the Anthropic SDK's new default doesn't apply. What gets sent is the value in his own request body, and that field is the place to look when he wants to know which version the lookup tool uses.